Before a public library approves a cataloguing project, its board wants a cost forecast. The tool will send donated books' cover text to Claude and get back title, author and genre in a fixed shape. The developer's draft forecast counts only the prompt and the successful answers.

Fixed-shape answers come from structured outputs on the Claude API, where a schema goes in `output_config.format`. Two items are missing from the draft.

First, Claude automatically receives an additional system prompt that explains the output format. It raises the input token count slightly, and those tokens are charged as any other system prompt's tokens are.

Second, a failed answer is not guaranteed to be free. In the rare case that Claude isn't able to match the schema, the request might still be billed. On models later than Claude 5.5, a stop reason can show when a response didn't match.